In the Anthropic webinar "Claude for Marketing Ops and Analytics", Ian Chan and Annabel Custer of Anthropic's marketing team walk through how they rebuilt a weekly metrics report with Claude Cowork. By the webinar's account, putting the report together used to take two days and now takes two hours. It is one of two workflows that the webinar teaches viewers to build.